`usage.cache_creation_input_tokens` in a Claude Messages API response confirms whether a cache pre-warm request (`max_tokens: 0`) wrote to the prompt cache. A pre-warm incurs a cache write charge when the prefix is not already cached, just as any other request does. Zero output tokens are billed. A response showing `"cache_creation_input_tokens": 5120` and `"output_tokens": 0` reports a write of 5,120 tokens.